**Speed-to-lead checks the thread before replying**

The speed-to-lead skill in Anthropic's Small Business plugin tells Claude to check the message thread itself and not to treat everything unanswered in the skill's own log as needing a reply. If anyone from the business has already responded, Claude is to leave the inquiry alone and note it in the digest, the summary of inquiries presented to the owner. The skill's gotchas file calls the mistake "replying underneath a human" and says it looks disorganized to the prospect and undermines the person who actually handled the inquiry.